**Troubleshooting: an App Attest app gets a 400 from Claude Opus 5.6 while API keys succeed**

*What you see.* A Swift app for iOS calls Claude Opus 5.6 through App Attest and receives a 400 error. The organization's Developer API keys reach the same model without trouble. The organization has legacy zero data retention (Legacy ZDR).

*Background.* App Attest is an authentication option of its own on Claude Platform, listed next to API keys and not as a type of key. iOS and macOS apps reach it through the Claude for Foundation Models Swift package, Claude Platform's library for Apple Foundation Models, where the app-side configuration lives: the app passes its integration's client ID (`clid_...`) to `.appAttest(clientID:)`. The package is in beta, needs the OS 27 betas, and its APIs might change during the beta.

*Cause.* Claude Opus 5.6 and Claude Fable 5.2 are examples of Covered Models, which require 30-day data retention. Under Legacy ZDR, an App Attest app's requests to Covered Models return 400, even if Developer API keys can call those models with Legacy ZDR. A working API key is therefore no evidence that the app's requests will pass.

*Fix.* Enable 30-day retention for the workspace that the app integration belongs to. The setting also covers Developer API key requests in that workspace. When the app calls a Covered Model, Anthropic retains the request, including the earlier messages it contains, and the response, so declare this in the App Store privacy details and the privacy policy.

*A separate limit.* App Attest apps can call any Claude model available to all customers, but not special-access models such as Claude Mythos models, and not relaxed safeguards, even when the organization has that access.